**The tres-cost-basis Skill: Scope and Connection**

The TRES Finance plugin for Claude Code covers blockchain accounting workflows, ledger management and transaction analysis. One of its skills, tres-cost-basis, is published in the anthropics/claude-plugins-community GitHub repository. It is an end-to-end skill for managing cost basis calculation, strategy configuration, reevaluations, financial issue review and related operations in TRES Finance, and it deals with how an organization's crypto assets are costed.

Its operations fall into a few groups. For the calculation itself, the skill can check status and trigger a recalculation. For configuration, it can view or change the cost basis strategy, set fiat prices in bulk and configure spec-ID lot disposal rules. Reevaluations and impairments are managed through it as well. On the output side, it reviews financial issues, shows cost basis results per asset and exports cost basis reports.

All of these operations depend on the TRES Finance MCP connector, which the skill lists as a requirement. Every call goes to the MCP server named `user-tres-finance`. That server carries a naming rule: variable keys and nested input fields must be written in camelCase. A field for an asset class is therefore `assetClassId`, and the form `asset_class_id` is wrong.

Step 1 of the skill is authentication. Claude is told to call `get_viewer`, passing no arguments, and to confirm the organization's name with the user if there is any ambiguity about it.